A procurement analyst at a manufacturer is told that the company will need forty more servers of one type. He wants to see what the company is already running, find the item among the things it can buy, and weigh the discount deals on offer for that amount.

The Archera connector in the Claude marketplace handles those three steps for AWS, Azure and Google Cloud. According to Archera's listing, a user can search the live resource inventory, meaning the resources in their own cloud, and search the catalog of purchasable SKUs, the individual items available to buy. The user can then compare commitment offers for a given SKU and quantity.

In practice, the analyst asks Claude in plain language, giving the SKU and the quantity of forty. The connector's catalog tools are `catalog_sku_attributes`, `catalog_sku_details` and `catalog_sku_offer_comparison`.